An Admin API key, recognizable by its `sk-ant-admin...` prefix, authenticates requests to most endpoints of Anthropic's Admin API, which manages an organization. Organization admins create these keys in the Claude Console. An organization-scoped API key linked to a user or service account covers most endpoints as well. Either kind goes in the `ANTHROPIC_API_KEY` environment variable, which the default SDK client and the `ant` CLI read automatically.